Making a service account a `workspace_admin` of a workspace from the command line takes one curl request to the Claude API, with the account's tagged ID and the role in a JSON body:

```bash
curl https://api.anthropic.com/v1/organizations/workspaces/$WORKSPACE_ID/service_accounts \
    -H 'Content-Type: application/json' \
    -H 'anthropic-version: 2026-10-21' \
    -H "Authorization: Bearer $ANTHROPIC_API_KEY" \
    -d '{
          "service_account_id": "svac_01SDCCSbTxrXDpWc1phhtcfK",
          "workspace_role": "workspace_admin"
        }'
```

The bearer value has to be an `org:admin`-scoped OAuth access token rather than an Admin API key. This command calls the beta Create Service Account Workspace Member endpoint.